The heading "Important Notes:" introduces the final three instructions in Anthropic's example prompt for moderating a batch of messages with Claude:

```
Important Notes:
- Remember to analyze every message for a violation.
- Select any number of violations that reasonably apply.
- Do not include markdown formatting or code fences in your response.
```

The first covers completeness across the batch, the second leaves the count of violations open, and the third concerns the formatting of the JSON reply that the prompt requests.